**Q: Can I count on confirmations being first in, first out? Our reviewers clear a queue of Claude Managed Agents tool calls and sometimes skip ahead to the easy ones.**

**A:** Expect any order. With async tools in Claude Managed Agents (beta, header `managed-agents-2026-04-01`), where scripts make the agent's tool calls, a call that you allow can start while an earlier call still waits for confirmation. Suppose a backup call is pending and a delete call arrives after it. If a reviewer skips the backup and allows the delete, the delete can start first. An unanswered earlier call is not a barrier for later ones, so a reviewer should check what else is still waiting before allowing a call whose safety depends on sequence.